# Reading a long document with Claude for Word

Claude for Word is an add-in that places Claude inside Microsoft Word, generally available on Pro, Max, Team, and Enterprise plans. It offers two ways to find what a document says, and both lead back to the text itself.

The first is direct questioning. A reader asks about a particular section, clause, or defined term, with prompts such as "Summarize the key commercial terms in this agreement" or "What assumptions drive the revenue forecast in section 3?" Each answer includes clickable citations. Selecting a citation moves Word straight to the section being referenced, so the claim can be read against the original passage.

The second is semantic navigation, which locates every provision or passage that touches a chosen theme. The results are thematic matches, not only keyword hits, so a passage can be found by its subject as well as by the words it happens to use. Typical requests are "Where does this agreement address termination?" and "Find every provision touching data retention." Clicking any result jumps to that location in the document.

The two tools suit different starting points. A question fits when the reader wants an answer about a known clause or term. Semantic navigation fits when the reader wants the full set of places where a theme appears.

Claude recognizes common document patterns, among them standard contract structures, cross-references, defined terms, and multi-level legal numbering. That recognition comes with a caution: users should confirm that the output matches their own specific requirements and the standard positions of their firm.